An airline caterer's on-call channel keeps getting the alert "setting disabled" for one of its Claude organizations. The administrators there say they never switched anything off and can't change the setting in question. The alerting code defaults any value it can't find to `false`.

That default is the bug. In the Compliance API's effective organization settings response (`GET /v1/compliance/organizations/{org_uuid}/settings`), the rows in the `settings` list vary by organization. A setting is omitted when the organization's administrators cannot change it, either because Anthropic policy controls it or because it isn't available to that organization. Read a missing row as "not controllable by this organization's administrators", never as "off".

The alert needs three states for a boolean row such as `content_redaction_enabled`: `true`, `false`, and absent. Only an explicit `false` in `value` should trigger the "disabled" message.